# How to run a Managed Service engagement in the Anthropic Cyber Defender Program

These steps are for an organization approved through Anthropic's Cyber Verification Program (CVP) to offer a Managed Service. They follow version 1.0 of the Cyber Defender Program Requirements, effective November 16, 2026, which supplement the Anthropic Cyber Defender Partner Addendum. The Addendum prevails in a conflict, although the Program Requirements can impose extra or more specific duties that do not lessen your Addendum obligations.

1. **Confirm the baseline.** Look up the access tier at which you make the Program Model (the model named in your Offering Approval) available, and meet the matching "Cyber Verification Program Security Requirements" in the Cyber Verification Program Addendum. If Anthropic has given you further written security requirements for any other Program Model, meet those too.
2. **Verify the client.** Check the identity and legitimacy of each approved End Customer before the engagement starts.
3. **Obtain written authorization.** Hold the client's written authorization for the systems in scope, also before any engagement.
4. **Document the engagement.** Record the Approved End Customer, the authorized scope and the dates, and be ready to produce that record when Anthropic asks.
5. **Keep model use inside the engagement.** Use of the model outside a registered engagement, or for explicit internal security efforts, is treated as out-of-scope traffic.
6. **Hand over deliverables only.** Give the client finished artifacts such as reports, findings and PRs. Do not give direct model access, transcripts or raw model output.

The Managed Services controls in steps 2 through 6 must be implemented and maintained at all times.